**A project PDF whose marking is missing from its metadata**

A construction company keeps bid documents in claude.ai projects. A developer's tool lists each project's attachments, calls Get file metadata for every PDF, and never sees a classification, although PDFs attached to ordinary chats show one.

This is how the Compliance API treats project files. It reports Microsoft Purview sensitivity labels (MIP labels, in beta for Claude Enterprise organizations) in `purview_sensitivity_labels`, and in file metadata and chat messages that field is always absent or `null` for project files. Retrying the call won't change the result.

The Activity Feed might show the label instead. The tool should read the upload activities there, including `claude_project_file_uploaded` and `claude_project_document_uploaded`, which can carry the same `purview_sensitivity_labels` field. The feed is no guarantee: Word and PowerPoint files in a project on claude.ai, for example, reach Claude only as text and have no labels. When the feed has nothing, the label remains unknown.